Four youth-soccer league organizers are ready to trial a match-report writer, and its developer has clicked around the Claude Console without finding where to name them. The writer uses Linked billing, in beta on the Claude API, where customers link their organizations to an app and Anthropic charges them for requests billed to them. Until the app is live, only people on its **Test users** list can link.

1. Go to the OAuth apps page at https://platform.claude.com/customers/oauth-apps and open the app.
2. Select the **Settings** tab and look under **Who can link** for **Test users**.
3. Type the email address of one organizer's Claude account and click **Add**, then repeat for the other three.
4. Finish by clicking **Save changes**.

The developer needs the Admin role in the organization that owns the app.